**Removing a Skill that has many versions**

A developer at an accounting firm cleans up outdated Agent Skills with a PHP script. Deletion used to be refused while any version existed, so the script loops over every version first and removes the Skill last.

That loop is unnecessary since version 0.45.0 of the Anthropic PHP SDK (2026-08-31). The beta Skills service now deletes a Skill together with all of its versions in one call:

```php
$deleted = $client->beta->skills->delete($skillID);
```

The return type changed too: the call gives back `Anthropic\Beta\Skills\BetaDeletedSkill`, where earlier releases returned `SkillDeleteResponse`. Type hints that name the old class need updating.

The old refusal also worked as a guard against mistakes. On 0.45.0 or later, existing versions no longer stop the deletion, so a script that relied on being refused should confirm `$skillID` before it calls `delete()`.